**Weighing a move from prompt-based extraction to tools**

Sunita leads the engineering team at an events company. Their code pulls venue details out of emails with Claude on Amazon Bedrock, using message pre-fills and stop sequences, and she must decide whether a rewrite for steadier results is worth a sprint.

The alternative is tool-based structured output, where a tool's input schema describes the wanted data and Claude passes that data as the arguments of a tool call. It brings four benefits:

- It is more reliable than prompt-based extraction.
- The structure is guaranteed to match the schema.
- Message pre-fills and stop sequences are no longer needed.
- Validation is built in through the tool schema.

The main tradeoff is complexity. Sunita's team would have to write detailed schemas for the venue fields and handle tool responses in their code.